An in-house attorney has gone through setup interviews for several legal plugins at work, and each one wanted to understand her company. Her younger brother starts law school this fall and asks her what the student version will want to know about him.

The focus is different. In Anthropic's claude-for-legal repository, the cold-start-interview skill of the law-student plugin states its purpose this way: "The other cold-starts learn an organization. This one learns you." A cold-start is a plugin's first-run setup interview. For the law-student plugin, it aims to learn how the student studies, what they avoid, and whether they want to be pushed or scaffolded. Her brother should therefore expect questions about his classes, his strong and shaky areas, and his choice between the drill-me and explain-to-me learning styles. He starts it with `/law-student:cold-start-interview`.